The team-chat skill of the Zoom plugin, a partner-built plugin for Claude, lists two pitfalls for anyone building scheduled alerts in Zoom Team Chat. The first concerns token storage: "Don’t store tokens in plaintext." The second concerns the cron job, the scheduled task that sends the alert. The skill says to make it idempotent, meaning that running it again does not repeat its effect, so that duplicate messages are avoided.